**Scanning user-created skills and allowing projects in Claude Desktop**

Two true-or-false controls arrived for Claude Desktop administrators with v4.4212.0 on 2026-10-29: one for scanning skills that users create, which shipped as a Beta, and one for allowing projects. In the JSON form, used for local-file or bootstrap configuration, both are members of `workspace`:

```json
{
  "workspace": {
    "skillScanningEnabled": true,
    "projectsEnabled": true
  }
}
```

For MDM deployment, the scan is controlled by `skillScanningEnabled` and projects by `projectsEnabled`.